`slide-templates.md`, the pitch-deck skill's content mapping reference in Anthropic's anthropics/financial-services repository, says of transaction comparables slides that "Multiples should be calculated from transaction data, not just copied." A multiple such as EV/Revenue or EV/EBITDA is computed as EV ÷ Metric. The summary statistics for the multiples, which are mean, median, high and low, must likewise be calculated across all transactions in the table.